`roles/claude.user`, granted on the project to the identity that makes the calls, is one of several things needed before calling Claude Models on Google Cloud (Anthropic managed). The same identity also needs Application Default Credentials. The Google Cloud project must have an active subscription and an Anthropic organization whose setup is complete. You need two values at hand as well, the project ID and the workspace ID. For local development, the gcloud CLI has to be installed too.